# Troubleshooting: a Claude Code variable in a settings file does nothing

**Symptom.** You added an environment variable under the `env` key of a Claude Code settings file, and the behavior did not change.

**Cause.** Some variables are ignored in certain files. Four of them fall into two groups.

## Ignored in project and local settings

`CLAUDE_CODE_TMPDIR` moves Claude Code's internal temp files away from the default, which is `/tmp` on macOS and `os.tmpdir()` on Linux and Windows. Set it in your shell, user settings or managed settings. When you check the result, look one level down: Claude Code adds `/claude-{uid}/` to the path on Unix and `/claude/` on Windows.

`CLAUDE_CODE_USER_DIALOG_TIMEOUT_MS` gives a deadline in milliseconds to the dialogs covered by the `dialogExpiry` setting, and it overrides that setting. Zero or a negative number removes the deadline.

## Not activated by any settings `env` block

These must be in the environment that launches `claude`:

```bash
export CLAUDE_CODE_TRANSCRIPT_LOCAL_GC=1
export CLAUDE_CODE_WARN_DISK_FREE_GIB=10
claude
```

`CLAUDE_CODE_TRANSCRIPT_LOCAL_GC` needs v2.1.287 or later and targets long `-p` or Agent SDK sessions. If the transcript file still doesn't shrink, check the conditions: trimming happens after a compaction, only when the file is larger than 5 MB, and it removes the history from before that compaction. On v2.1.296 or later it is skipped when the file would shrink by less than 10%. A resumed session shows the same conversation, trimmed or not.

`CLAUDE_CODE_WARN_DISK_FREE_GIB` needs v2.1.304 or later. It takes a whole number of GiB, and when free space on the working directory's filesystem drops below it, Claude gets a system reminder with the amount free. A value such as `10G` is not plain digits and leaves the reminder off, as do `0` and an unset variable.